Traffic to Elena's sports scores API jumps during matches and falls afterward. She is tired of adding and removing copies of the app by hand.

The example Kubernetes Operations skill, in the enterprise-devops sample of Anthropic's plugin-dev advanced plugin example (anthropics/claude-plugins-official), covers this under horizontal pod autoscaling, which scales automatically based on metrics. It uses an `autoscaling/v2` HorizontalPodAutoscaler:

```yaml
apiVersion: autoscaling/v2
kind: HorizontalPodAutoscaler
metadata:
  name: api-hpa
spec:
  scaleTargetRef:
    apiVersion: apps/v1
    kind: Deployment
    name: api
  minReplicas: 2
  maxReplicas: 10
  metrics:
    - type: Resource
      resource:
        name: cpu
        target:
          type: Utilization
          averageUtilization: 70
```

`scaleTargetRef` points to the Deployment being scaled, here `api`. The sample sets a floor of 2 replicas, a ceiling of 10 and a CPU `averageUtilization` target of 70. Elena would put her own Deployment's name in `scaleTargetRef`.